**Knowing when all plugin usage rows have been read**

A client collecting an organization's plugin usage from the Claude API may need several requests, since the results are paginated. Each response carries a cursor for the next page, and the client is finished when that cursor comes back null. The cursor is opaque, and it goes into the next request's `page` parameter. It appears as `next_page`, alongside the `data` array that holds the `AnalyticsPluginActivity` rows. Together these two fields make up the response of Get Plugin Usage, `GET /v1/organizations/analytics/plugins`.